**Q: I'm reading through the pr-review-crew code. I take it sandbox.py is also the file that runs the proofs and tests the fixes?**

That job belongs to a different file. In the pr-review-crew quickstart from anthropics/claude-quickstarts, `checks.py` holds what the crew's own code runs: each proof (a failing test that shows a bug is real), each fix, and all the fixes together. `sandbox.py` supplies the containment: the jail for every command, the hook on every tool call, and the limits for each step. The two meet in practice, since the README says every command an agent runs and every test the crew's code runs goes inside `bubblewrap`, with no network and no key.